**What every follow-up request has to carry**

A wedding-planning app lets Claude check a venue provider's calendar, which sits behind an OAuth login. The first draft attaches the server details to the opening message only and hard-codes an access token copied during setup.

Claude's MCP connector (beta) reaches remote Model Context Protocol servers without a separate MCP client. With the Messages API, `mcp_servers` and a matching `mcp_toolset` in `tools` are passed on each request:

```json
{
  "model": "claude-opus-5-6",
  "max_tokens": 1000,
  "messages": [{"role": "user", "content": "Is the barn free on Saturday?"}],
  "mcp_servers": [
    {
      "type": "url",
      "url": "https://mcp.example.com/sse",
      "name": "example-mcp",
      "authorization_token": "YOUR_TOKEN"
    }
  ],
  "tools": [{"type": "mcp_toolset", "mcp_server_name": "example-mcp"}]
}
```

For OAuth servers, obtaining and refreshing the access token is the developer's job. The app needs its own renewal step that puts a current token in `authorization_token`. A beta header such as `mcp-client-2025-11-20` is required as well.